A parse error caused by a paragraph of arithmetic ahead of the JSON is a familiar result of asking Claude Sonnet 5.5 for JSON through prompt wording alone on a multistep task. The cleanest fix changes how the format is requested, so that the response text is guaranteed to be JSON fitting your schema. On the Claude API that mechanism is called structured outputs. Keep prompt-based JSON requests only for situations where structured outputs can't be used.